**A finished session whose process was gone by evening**

Sven, a technical writer, had a Claude Code background session draft a changelog in the morning. Hours later he notices that its process no longer exists, and he fears that the discussion is lost.

Nothing is lost. The supervisor, the background service that runs these sessions, can stop a session's process to free resources when the session is finished or waiting for the next message and has been unattached for an hour or more. The conversation stays on disk, and the session resumes where it left off the next time Sven attaches or replies.

```bash
claude attach <id>
```

If he prefers the process to keep running, he pins the session with `Ctrl+T`. Agent view, opened with `claude agents`, is in research preview, so its keyboard shortcuts may change.